**Same call, different old behavior, now an error in both PHP and Ruby**

Given a key and a token together, the older Anthropic SDKs disagreed: PHP put each in its own header, while Ruby dropped the token and sent the key. For Claude API version `2026-10-21`, neither client allows it. Ruby permits at most one of `api_key:`, `auth_token:`, `credentials:`, and `config:`, and raises `ArgumentError` otherwise (its platform clients follow their own rules). PHP permits at most one of `apiKey`, `authToken`, and `credentials`, and throws `\InvalidArgumentException`.

```ruby
Anthropic::Client.new(api_key: api_key, auth_token: auth_token) # raises
Anthropic::Client.new(api_key: api_key)                         # works
```

```php
$client = new Client(apiKey: $key, authToken: $token); // throws
```